**`tool_choice` has two defaults**

`tool_choice`, the Messages API parameter that sets whether Claude calls tools, has no single default. Its value when omitted follows from the request's `tools`. If tools are supplied, it is `auto`, meaning that Claude determines whether to call one. If no tools are supplied, it is `none`, meaning that Claude can't call tools. The same parameter appears as `toolChoice` in the Java and PHP SDKs and as `ToolChoice` in C# and Go.